Admin API rate limits come in two parts. The endpoints share one limit of 100 requests per minute for each organization. Invite creation is the exception, with its own limit of 1,200 requests per hour in place of the shared one. A request that exceeds a limit gets 429 Too Many Requests. These limits apply when managing a Claude Enterprise organization's members, invites, groups and custom roles.